A Claude Tag session begun in Slack may run in an Anthropic-managed cloud environment or on a self-hosted runner pool. A Cowork session begun on claude.ai web or mobile runs in the cloud, in an environment that Anthropic manages. Both count as remote sessions, and so does any session in the new projects experience, wherever it runs. Claude Enterprise organizations obtain transcripts of all three from the Compliance API remote session endpoints.